**`displayName` exists at two levels of a Managed Agents vault**

`displayName` names either a vault or a credential, depending on the builder. In the Anthropic Java SDK for Claude Managed Agents (beta), `VaultCreateParams.builder()` uses it for the vault, which stores MCP server credentials. `CredentialCreateParams.builder()` uses it for a credential inside that vault, and that builder also takes the credential's `auth`.

```java
// Vault
VaultCreateParams.builder().displayName("Alice");

// Credential; auth is a built BetaManagedAgentsMcpOAuthCreateParams
CredentialCreateParams.builder().displayName("Alice's Slack").auth(auth).build();
```